**Q: While catching up on a Claude Managed Agents session with `events.list()`, I see entries whose `processed_at` is empty. Should those go into my seen-IDs set like everything else?**

No, leave them out entirely. `processed_at` is the timestamp set when an event finishes processing, so a history entry without one is still queued. The live stream sends it once it has been processed. If its ID is already in your set by then, your dedupe check discards that delivery and the processed version never gets handled.

In the TypeScript SDK, put the skip ahead of the line that records the ID:

```ts
for await (const event of client.beta.sessions.events.list(session.id)) {
  if (!event.processed_at) continue // queued: the stream sends it later
  seenEventIds.add(event.id)
  handle(event)
}
```

Open the live stream before running this loop, so that it is already buffering server-side.